Three tour operators license the same trip-planning assistant, which reads hotel brochures and ferry timetables. One reaches Claude through the Claude API, another through Claude Platform on AWS, and the third through Claude Models on Google Cloud (Anthropic managed). The developer is considering a separate file-to-text converter for each customer in case one of them can't take the documents directly.

He can skip the converters. PDF support, Claude's ability to read a PDF's text and visuals, is available on all three platforms for all models, through both the Messages API and Managed Agents.

Similar names need care if a fourth customer arrives. Amazon Bedrock, Amazon Bedrock (bedrock-runtime) and Claude Models on Google Cloud (Google managed) are different platforms, and they accept PDFs from base64 sources only.